Linking a Google Cloud project in the Verification Portal for Claude Platform requires the project to grant a role to Anthropic's verifier service account, whose name appears in the setup command. If organization policy blocks the grant, have the Google Cloud organization admins permit it for this project, then rerun the command. A policy that accepts only whole organizations needs an ID, which you request from your Anthropic account team. These steps fix the error “do not belong to a permitted customer”.